**How fast can our pipeline upload plugin versions?**

*We maintain a lot of plugins for our Claude Enterprise org and plan several parallel jobs, each with its own plugin. I figured every plugin or endpoint gets a separate allowance.*

The allowance is pooled. Create Plugin Version (`POST /v1/organizations/plugins/{plugin_id}/versions`) in the Claude Plugins API is limited to 60 requests per minute per organization, and those 60 are shared by every Plugins API request that creates, changes, or deletes something. Parallel jobs all draw on the same budget, whichever Plugin they target. If another script makes 20 delete or change requests in a given minute, 40 remain for version uploads, so pace the jobs against the organization-wide total.